How was Claude Sonnet 5.5 evaluated for safety, and what was decided about deploying it? Anthropic answers both questions in a single document written for that model version. Someone researching the safety testing behind `claude-sonnet-5-5`, or the decisions made around its deployment, should open the model's system card, which is available at https://www.anthropic.com/document/claude-sonnet-5-5-system-card.